Whether a Claude Enterprise member's per-user spend limit is currently under an automatic raise can be read from the limit itself in the Claude platform's organization API. If a raise exists, the limit carries a `SpendLimitAutoRaise` object describing it; if not, the value is `null`. No other type of spend limit is able to have such a raise. The value is read-only and lives in the `auto_raise` field of the `SpendLimit` object.